`build-mcp-server`, the entry skill of Anthropic's `mcp-server-dev` plugin, recommends one of four paths for a new MCP server:

- Remote streamable-HTTP, which it scaffolds inline.
- MCP app, which it hands off to `build-mcp-app`, the skill for in-chat UI widgets.
- MCPB, which it hands off to `build-mcpb`, the skill that packages a local stdio server with its runtime.
- Local stdio prototype, which it scaffolds inline with an MCPB upgrade note.